A newsroom tool indexes archive footage in the background while `claude-opus-5-6` drafts a story. In one response, Claude looks up a reporter's byline and also asks to pause. The lookup takes under a second, but its answer reaches Claude five minutes late.

The delay comes from how the application handles the `wait` call of async tools on the Claude Messages API. All tool calls in a response are answered by a single `user` message. Holding `wait`, meaning leaving it unanswered, holds back the lookup's first result as well.

When a response calls `wait` alongside any other tool, skip the hold and answer both together. The rule also covers a server tool call or an MCP connector call that has no result. With indexing still running and nothing new to deliver, the recommended answer to `wait` is `No news. The wait ended after 0 seconds.`